**Q: Honestly, my biggest worry with a long migration is losing the session halfway through. Has anyone shown that the Claude Code Migration Kit can pick up where it left off?**

One of its test runs showed this by accident. During Run 2, the C → Rust port on 2026-06-11, the repository was relocated mid-run because of a workstation security policy on freshly built binaries. A brand-new session then resumed correctly at "Step 5, one failing test", working from the state on disk alone. The kit's RUN-NOTES.md records this as a side receipt and treats it as proof of the resume thesis, the idea that a fresh session can continue from disk state, under harsher conditions than had been planned.